A Figma plugin developed by Anthropic's Growth Marketing team appeared in "How Anthropic teams use Claude Code", published on July 24, 2025. The plugin identified frames and programmatically generated up to 100 ad variations by swapping headlines and descriptions. According to Anthropic, it reduced hours of copy-pasting to half a second per batch of ads.